**Q: Just finished importing memory into Claude. Quick way to check what it picked up?**

Click the "See what Claude learned about you" button. It starts a new conversation with this prompt:

```
I updated my memory. What did you learn about me?
```

The button is part of the import flow in both the new and the legacy memory experiences. Timing differs: updated memory shows up shortly after the import completes in the new experience, and within 24 hours in the legacy one. Some items may be missing, because memory imports are experimental and Claude may not retain imported personal details that are unrelated to work.